Following a hardening checklist, Farid switched off file transfer on his team's servers and limited every SSH connection to one session. Now data engineers want Claude to work on pipelines stored there.

Both settings matter for SSH remote sessions in Claude Desktop. Farid should turn on the SFTP subsystem in the host's SSH server. Linux and macOS hosts can run without it under extra conditions, with some features off. If devices use Claude Desktop's built-in SSH client, the server must also allow several sessions on one connection. Where `sshd_config` sets `MaxSessions 1`, he can raise the limit, for example to OpenSSH's default:

```
MaxSessions 10
```

If he can't change that limit, the alternative is to have devices use the OpenSSH client instead of the built-in one.